**Authorization server discovery metadata for Claude connectors**

Authorization server discovery metadata is the document that a connector's authorization server publishes about itself, and Claude needs it to complete OAuth discovery for a remote MCP server. Two formats are accepted: RFC 8414 authorization server metadata or OpenID Connect Discovery 1.0. The authorization server must serve it at its own `/.well-known/` paths. Its host must also be reachable from Anthropic's published egress range, the IP range from which the discovery requests arrive.